**Is `github_repository` really GitHub-only?** The name put me off, and I've been hunting for a generic Git resource in self-hosted Claude Managed Agents.

You can stop looking: `github_repository` is the resource type for any Git host, provided you've allowed that host on your server. Add the resource when you create the session, with the repository's HTTPS URL and an access token. The Claude Managed Agents "Accessing GitHub" requests, token rotation included, work against your self-hosted server too. Before attaching, find out who has commit access. Anyone who can commit to the repository can instruct the agent through the skills in its `.claude/skills` directory.